An MCP client can skip needless refetches during quiet periods and still learn at once when a list changes, provided the server offers both a time-to-live and push notifications. If the server offers only the time-to-live, which is also permitted, expiry is what the client depends on entirely. In the 2026-07-28 Model Context Protocol specification, the time-to-live is the `ttlMs` field on results, and the notification support is advertised as `listChanged: true` in the server's capabilities.